**Running data workflows the same way every time**

A person who wants their AI to carry out a data workflow identically on each run, and to keep a record of every run, can find a plugin with that stated purpose in the Claude marketplace on claude.com. According to the plugin's own listing, the consistency holds on any model, and the person's data stays on their own computer. The plugin is called Recipe360.